A developer wondering when Claude will call a tool that lives on an outside company's server can apply what holds for tools in general on the Claude API, since the triggering behavior is the same. No separate triggering rules come into play after the server is connected. This holds for remote MCP tools, which are supplied over the MCP protocol by servers connected through Anthropic's MCP connector.